**Case narrative: a GitHub token is replaced mid-project (Claude Managed Agents, Ruby SDK)**

On Monday, Lena started a Claude Managed Agents session from Ruby, using the `client.beta` namespace and an agent created earlier. The agent needed one codebase, so she mounted it as a session resource of type `github_repository`.

```ruby
session = client.beta.sessions.create(
  agent: agent.id,
  environment_id: environment.id,
  async_tools: {type: "enabled"},
  vault_ids: [vault.id],
  resources: [
    {
      type: "github_repository",
      url: "https://github.com/org/repo",
      mount_path: "/workspace/repo",
      authorization_token: "ghp_your_github_token"
    }
  ]
)
```

On Wednesday her team issued a new GitHub token. Lena looked up the mounted repository among the session's resources, then updated it:

```ruby
listed = client.beta.sessions.resources.list(session.id)
repo_resource_id = listed.data.first.id

client.beta.sessions.resources.update(
  repo_resource_id,
  session_id: session.id,
  authorization_token: "ghp_your_new_github_token"
)
```

The repository was the session's only resource, so the first entry was the right one. Her update named just the new token and repeated neither the `url` nor the `mount_path`.

Friday's task touched two codebases. For that session she wrote two hashes in the array, with distinct mount paths and a token in each:

```ruby
resources = [
  {type: "github_repository", url: "https://github.com/org/frontend",
   mount_path: "/workspace/frontend", authorization_token: "ghp_your_new_github_token"},
  {type: "github_repository", url: "https://github.com/org/backend",
   mount_path: "/workspace/backend", authorization_token: "ghp_your_new_github_token"}
]
```

She left herself a comment: this session holds two repository resources, so `listed.data.first` reaches only one of them, and the next rotation has to identify each resource it means to change.